**A result that fails the final re-run**

The final re-run of a measured latency-optimization search for a Claude API workload is a fresh full pass on the eval, and a chosen result can fail there. Failure means missing the quality bar or breaking the limit on the second wait, a latency measure capped alongside the main one. The result is then replaced by the next configuration in its tied set, or by the next eligible configuration, and the replacement is re-run.